Trying to override `Host` or `Content-Length` through a Claude Tag Bundle credential isn't allowed. The same holds for `Connection`, `Keep-Alive`, `TE`, `Trailer`, `Transfer-Encoding`, `Upgrade` and every header that starts with `Proxy-`. Duplicates are ruled out too: one credential can list a header name only once, and the comparison disregards upper and lower case. These restrictions govern the `headers` list of the `bearer` credential type, which is part of the beta Claude Tag API that only Claude Enterprise organizations can access.